**The MCP server lists a tool as `weather_current`. I figured I could shorten it to `weather` in my `tools/call`. Fine, right?**

That isn't fine. In a Model Context Protocol (MCP) `tools/call` request, `name` must be an exact match for the tool name returned by the `tools/list` discovery response, because the server relies on it to identify which tool to execute. Send `weather_current`, not a simplified version.

The `arguments` field is likewise tied to discovery: it holds the input parameters as the tool's `inputSchema` (its JSON Schema for inputs) defines them. For the example `weather_current` tool, `location` is required and `units` is optional with a default of `metric`, so these two fields of `params` are valid:

```json
{
  "name": "weather_current",
  "arguments": { "location": "San Francisco", "units": "imperial" }
}
```